**Q: I log every shell command in Claude Code with a `PreToolUse` hook, but the commands my skills run at load time never show up in the log. Is my hook broken?**

Your hook is probably fine. `PreToolUse` hooks don't fire for injected commands, meaning the `` !`<command>` `` placeholders and ` ```! ` blocks that Claude Code runs as a skill loads, before the content is sent to Claude.

Use a `PreSkillShellCommand` hook for these. It lets you log or block the injected commands that pass the permission check. Claude Code tests each injected command against your permission rules first, without prompting, and a command that a deny rule matches aborts the skill invocation at that stage. Add the `PreSkillShellCommand` hook alongside your existing one to cover these commands.